**Code review: one key for three Anthropic reporting jobs**

The company in this review uses both the Claude Platform and Claude Enterprise. A pull request adds this internal job configuration:

```yaml
jobs:
  - name: coding_activity
    api: Claude Code Analytics API
    secret: console_admin_key
  - name: company_adoption
    api: Claude Enterprise Analytics API
    secret: console_admin_key
  - name: token_spend
    api: Claude Code Analytics API
    secret: console_admin_key
```

**`coding_activity`: approved.** Sessions, code changes and tool usage in Claude Code are what the Claude Code Analytics API tracks, and a Console Admin API key (`sk-ant-admin01-...`) is the credential it expects. An organization admin creates that key in the Claude Console.

**`company_adoption`: change the secret.** The API is right, because the Claude Enterprise Analytics API offers endpoints for engagement, adoption and cost data across chat, projects, Claude Code and more. The key is wrong: a Console Admin API key cannot call this API. Both analytics APIs appear under the Admin API reference, which may explain the mix-up, but they are separate APIs with different key types. Ask the primary owner for an Analytics API key, an Enterprise Admin API key with the `read:analytics` scope that is created in claude.ai. When writing the requests, work from the endpoint reference at https://platform.claude.com/docs/en/api/beta/organization/analytics, and send the `anthropic-version` header on every call.

**`token_spend`: change the API.** The ticket asks for the organization's token usage and costs. The Claude Code Analytics API gives daily Claude Code productivity metrics for each user, with an estimated cost by model among them, which is product analytics for a single product. Token and spend reporting belongs to the Usage and Cost Analytics API, available to Claude Console and Claude Enterprise organizations alike. For the Claude Enterprise side, the Analytics API key requested for `company_adoption` works with that API too.